As of June 18, 2026, `code_execution_20260120` played two roles among versions of the Claude API code execution tool. It added REPL state persistence, meaning that the state of the interactive code environment was retained, and it was the minimum version for programmatic tool calling. Supported models were Claude Fable 5, Claude Mythos 5, Claude Opus 4.5 and newer, and Claude Sonnet 4.5 and newer.